**Q: Tennr let Claude skip PR reviews? So it had free rein across the whole company's Slack?**

No, that posture was set for the offer tool channel. Abe Griffiths, Tennr's VP of Business Operations and Strategy, said that there Claude Tag, which brings Claude into Slack, should be proactive: "fix problems, modify code, skip PR reviews, and ship." He called that "obviously" wrong for a Product or Eng channel, where Claude's role is closer to info gathering or keeping the team organized. Drawing lines channel by channel, he said, gave Claude real autonomy where risk was low without granting it everywhere. Anthropic's September 2026 article added that rollout was quick because Tennr only allows protected health information (PHI) in a limited set of private channels, and per-channel scoping made approval easy.